Valentina Castro has no popular package of her own. What she does have is commit access on a large web framework, where her name appears on the project's list of committers. She asks whether that standing counts for Anthropic's offer of free Claude access.

It does, under the category called core contributors in the Claude for Open Source Program, which gives 6 months of free Claude Max 20x. That category is for anyone who is a listed committer or maintainer on a recognized foundation or language project. Anthropic's examples are CPython, the Rust team, the Node.js TSC, an Apache PMC, CNCF, Kubernetes, the Linux kernel, Django, Rails, or similar.

If Valentina's framework is Django, Rails, or a comparable recognized project, and she is listed there as a committer or maintainer, she matches this category and can apply.